**Messages API returning 503 `cmek_key_unreachable`. Retryable?**

**Answer:** Yes, you can retry those requests. On Claude Platform, the Messages API returns a 503 error with the code `cmek_key_unreachable` when the key management service holding your workspace's customer-managed key (CMEK) can't be reached. A CMEK is the key you keep in AWS KMS, Google Cloud KMS, or Azure Key Vault for Anthropic to encrypt your data with. Requests can keep succeeding for up to an hour after the service becomes unreachable, so the outage may have started before your first error. The fix is to restore access to your key management service. No one is notified about this event. CMEK access comes through Enterprise Frontier Safeguards, which is in beta, or Enterprise Data Controls.